# Decision guide: who can make this Claude Tag change?

Claude Tag settings apply per scope, meaning a channel, a workspace, or the whole organization. Before asking an admin for a change, check whether the change needs one.

**You want Claude to reach a system such as GitHub, Drive, Datadog, or one of your own APIs.** That is a connector, which defines the system and the credentials Claude uses for it. An Owner or Claude Tag admin sets it on the **Claude's connectors** tab or in a bundle under **Claude's access**. A channel manager can set it from the channel's Configure page, for assigned channels only.

**You want a plugin in your channel.** Owners and Claude Tag admins configure plugins and skills. Channel members can add plugins to their own channel as well, unless an admin has restricted editing.

**You want standing guidance, such as a team convention or an output format.** Use custom instructions, which are read in every session at the scope and outrank channel memory.

| Role | Scopes where it can set custom instructions |
| :- | :- |
| Owner | Any scope |
| Claude Tag admin | Workspace and channel |
| Channel member | Channel, from the Configure page |

**You want to change when Claude replies to a channel's messages.** The setting is **How Claude participates**, found only on channels. Members can change it from Slack or the Configure page, unless **Channel member edits** is set to **Block** for the scope.

**You want to change access or organization-wide behavior.** Go to `claude.ai/admin-settings/claude-tag`. Under **Claude's access**, the **Channels** tab has a page per scope, and the **Slack** page there covers the whole organization. Most of those controls require the Owner role or, on the Enterprise plan, the **Claude Tag Admin** permission.